**Q: I'm new to this. What should I have installed or signed up for before trying the road trip planner quickstart?**

The road trip planner, a Claude Managed Agents demo in anthropics/claude-quickstarts, needs these on your machine and account:

- Node 20 or later.
- The `ant` CLI, version 2.0 or later, installed with `brew install anthropics/tap/ant`.
- `jq`.
- Anthropic auth for an organization with Managed Agents access. Either run `ant auth login` once or use an API key from platform.claude.com.

Two vendor keys are also required, and both are free. The National Park Service API key is emailed instantly after you request it at https://www.nps.gov/subjects/developer/get-started.htm. The Windy Point Forecast API key has a free tier, documented at https://api.windy.com/point-forecast/docs.